**The chart comes back, the raw data doesn't**

Coaches on a rowing-club app upload race timing data, and Claude's code execution tool turns it into charts. The "save results" feature fetches both files, and the timing data always fails with status 400.

This is how the Files API on Claude Platform works. A file that the developer uploads has `"downloadable": false` in its metadata, and requesting its content returns a 400 "not downloadable" error. Downloads succeed for files created by skills or by the code execution tool, and for files that a Managed Agents agent writes to `/mnt/session/outputs/`.

The app should keep its own copy of the timing data and fetch only generated files. The chart's `file_id` appears in the `bash_code_execution_tool_result` block of the Messages response. The Python SDK call looks like this:

```python
file_content = client.files.download(file_id)

file_content.write_to_file("downloaded_file.txt")
```